Seeing what is next on the no-cows board, working with its cards and goals, reaching the Story and Jev's lessons, filing items and managing the board are all listed as the scope of one plugin for Claude. That plugin is No Cows, and this description of its coverage comes from its own listing in the marketplace on claude.com.